**Our agents run on claude-sonnet-4-6 and claude-haiku-4-5-20251001. Will they work with outcomes in Claude Managed Agents, and what else could we switch to?**

Both are supported. Outcomes, the beta feature where a grader scores the agent's work against a rubric and the agent revises, support these models:

- Opus: claude-opus-5-6, claude-opus-5-5, claude-opus-5, claude-opus-4-8, claude-opus-4-7, claude-opus-4-6, claude-opus-4-5-20251101
- Sonnet: claude-sonnet-5-6, claude-sonnet-5-5, claude-sonnet-5, claude-sonnet-4-6
- Haiku: claude-haiku-5-5, claude-haiku-4-5-20251001
- Fable: claude-fable-5-2, claude-fable-5-1, claude-fable-5
- Mythos: claude-mythos-5-2, claude-mythos-5-1, claude-mythos-5, claude-mythos-preview

Six of them belong to the 4.x generation: the four claude-opus-4 models, plus the two that your agents already use.